**A caching hint that works over stdio too**

HTTP headers cannot be counted on in the Model Context Protocol (MCP), which is transport-agnostic and runs over stdio and pluggable transports as well as HTTP. A freshness hint sent only through `Cache-Control` might be unavailable on those other transports. To behave the same everywhere, the hint is embedded in the JSON response body, where it appears as `ttlMs`, the number of milliseconds a result may be considered fresh. This design choice is explained in SEP-2549 "TTL for List Results", created 2026-04-09 and now Final, a historical record that omits later protocol changes.